**Pull request description: move history shortening to server-side compaction (Claude Mythos 5.2 data agent)**

**Why.** The agent trims old turns in its own code when a conversation gets long. Claude Mythos 5.2 has preserved thinking, meaning the Claude API compares each replayed `thinking` block with the `system` prompt, `tools` and messages that preceded it. Client-side rewriting of earlier turns therefore either loses the reasoning after the edit (`drop_block`) or fails the request (`error`). The preferred tools for an overlong conversation are server-side compaction and context editing.

**Changes.**

- The trimming code is gone, and server-side threshold compaction replaces it.
- Our summarization prompt moves into the compaction `instructions` parameter. Reviewers should know that on models with preserved thinking, threshold compaction with custom `instructions` summarizes without the earlier thinking.
- The client-side fallback compactor gains a guard: it never runs in the middle of a tool round. An assistant turn whose `tool_use` is still waiting for its `tool_result` is sent back with its thinking intact, and compaction waits until the result is in.
- Logs now name compaction as the one sanctioned boundary where the conversation prefix legitimately changes.

**Rejected suggestion.** A comment on the draft proposed re-rendering the system prompt and refreshing the tool list whenever a compaction block appears, on the theory that the check starts over there. The restart is narrower than that. After a threshold compaction block, checking begins afresh for `messages` only, while `system` and `tools` continue to be checked. Both stay exactly as first sent.